When the next turn of a chat will be answered by a different Claude model than the last one, the application has to decide what to put in `messages`. The answer is everything so far. Code that picks a model per request (a router) and code that substitutes a backup model (a fallback) both keep sending the conversation's entire history through the Messages API. One example is a router that starts a conversation on Claude Haiku 4.5 and continues it on Claude Haiku 5.5, a switch that preserves the earlier reasoning.